**Q: If dropping the MCP handshake already fixes the load balancer problem, why not leave sessions in as an optional feature?**

SEP-2575 does address that deployment problem for the Model Context Protocol (MCP): by removing the `initialize` handshake, it lets MCP work behind load balancers and without sticky routing. SEP-2567, "Sessionless MCP via Explicit State Handles" (created 2026-03-11, status Final), goes further and removes sessions entirely instead of keeping them as an opt-in capability. Its reasons are separate from routing. Optional sessions would still block list caching, they steer server authors toward session-scoped state where explicit IDs fit better, and they add a concept that everyone has to implement and learn. SEP-2567 is preserved as a historical record of the accepted design, so the current MCP specification holds the authoritative requirements.